**`claude-science uninstall` on Windows**

Running this in a terminal removes the Claude Science desktop app from Windows and keeps your data:

```bash
claude-science uninstall
```

Uninstalling **Claude Science** from Windows **Settings > Apps > Installed apps** also keeps the data. Either way, the uninstaller doesn't run while the app is running, so first right-click the Claude Science icon in the taskbar's notification area and choose **Quit Claude Science**. The app has closed and isn't offered for download again.